**My backend is written in Ruby. Does Anthropic have an SDK for it, or is Ruby left out?**

Ruby is covered. The Anthropic SDK for Ruby gives Ruby applications access to the Claude API, so your backend can send messages to Claude from ordinary Ruby code. The library ships as the `anthropic` gem and needs Ruby 3.2.0 or newer. Once it is in your Gemfile, you build a client with `Anthropic::Client.new` and make a request with `messages.create`, passing a model, a list of messages and a `max_tokens` value. The complete reference for the Ruby SDK is at platform.claude.com/docs/en/api/sdks/ruby.